An agent's `tools` array in Claude Managed Agents (beta) is capped at 256 entries. Each MCP tool wrapped as a custom tool uses one entry, and the built-in agent toolset uses one more. With 40 tools in `listed.tools`, the Python array below has 41 entries, where `to_custom_tool` maps one MCP tool to one `custom` declaration.

```python
tools=[
    {
        "type": "agent_toolset_20260401",
        "configs": [
            {"name": "web_search", "enabled": False},
            {"name": "web_fetch", "enabled": False},
        ],
    },
    *[to_custom_tool(tool) for tool in listed.tools],
]
```